Go code that lists several organization resources with the Anthropic SDK cannot assume a single result type across the beta `client.Beta.Organization` services. Listing a workspace's rate limits or its service accounts, with `Workspaces.RateLimits.List` or `Workspaces.ServiceAccounts.List`, produces a `*pagination.PageCursor[...]`. Listing users, workspaces or workspace members, with `Users.List`, `Workspaces.List` or `Workspaces.Members.List`, produces a `*pagination.Page[...]` instead.

```go
var members *pagination.Page[anthropic.BetaWorkspaceMember]
members, err = client.Beta.Organization.Workspaces.Members.List(ctx, workspaceID, anthropic.BetaOrganizationWorkspaceMemberListParams{})

var limits *pagination.PageCursor[anthropic.BetaWorkspaceRateLimit]
limits, err = client.Beta.Organization.Workspaces.RateLimits.List(ctx, workspaceID, anthropic.BetaOrganizationWorkspaceRateLimitListParams{})
```